`DeletedPluginInstallationSetting` is the object returned by a successful Remove Plugin Installation Setting call in the Plugins API for Claude Enterprise organizations. It confirms that one target's installation setting was removed, and it names the Plugin and the target in place of an ID. Its fields are `type`, always `plugin_installation_setting_deleted`; `plugin_id`, the Plugin's ID; and `target`, a `PluginInstallationTarget` saying whose setting was removed.

```json
{
  "plugin_id": "plugin_01JyHfbRkZvD1gW7oTqXc3Ne",
  "target": {
    "type": "organization"
  },
  "type": "plugin_installation_setting_deleted"
}
```